An end date going by, stored as `review_date`, is not what this Security posture activity reports. What it reports is a mismatch: the control's check result or current value is no longer the one the attestation was saved on, so the attestation ended and the control deserves another look. The Compliance API Activity Feed may deliver the activity late. In your SIEM (security information and event management system), find it by the `action` value `lapsed`:

```sql
type == "org_security_control_attestation_updated"
AND action == "lapsed"
```